**A terminal command that prints an organization's API keys**

From a terminal, one `curl` request retrieves a page of an organization's Claude API keys. It passes the credential as a bearer token read from `$ANTHROPIC_API_KEY` and includes the version string `2026-10-21`:

```bash
curl https://api.anthropic.com/v1/organizations/api_keys \
    -H 'anthropic-version: 2026-10-21' \
    -H "Authorization: Bearer $ANTHROPIC_API_KEY"
```

The version line can be dropped, since `anthropic-version` is an optional string header here. The operation being invoked is List API Keys, one of the beta organization endpoints.